# Troubleshooting: CLAUDE.md never shows up in my Agent SDK messages

**Symptom.** A TypeScript program built on the Claude Agent SDK prints every message that `query()` yields. The project has a CLAUDE.md file, but its text appears nowhere in the output, so it looks as if Claude never got it.

**Cause.** The printout cannot answer that question. CLAUDE.md leaves the system prompt unchanged, and the SDK injects its content into the conversation as project context. It travels as a system reminder, which is text that Claude Code adds to the conversation alongside the prompts your code sends. System reminders are left out of the SDK message stream, so the messages your code receives are not a record of what Claude saw.

**Fix.** Log the requests that Claude Code sends. Set `OTEL_LOG_RAW_API_BODIES` to `file:<dir>`, and each request body is written to that directory. In TypeScript the `env` option replaces the inherited environment, so spread `process.env` into it:

```typescript
import { query } from "@anthropic-ai/claude-agent-sdk";

for await (const message of query({
  prompt: "Review this authentication module",
  options: {
    systemPrompt: { type: "preset", preset: "claude_code" },
    env: { ...process.env, OTEL_LOG_RAW_API_BODIES: "file:/tmp/claude-requests" }
  }
})) {
  if (message.type === "result") console.log(message.subtype);
}
```

**What to look for.** Open a logged body and read its `messages` array. A reminder sits inside a user message between `<system-reminder>` tags or, on some models, arrives as its own message with the `system` role. Check for both forms before deciding the content is missing.

**If it really is absent.** The CLAUDE.md files that reach Claude are the ones your `settingSources` option loads. Leaving `'project'` out drops the project's CLAUDE.md, and `CLAUDE_CODE_DISABLE_CLAUDE_MDS=1` turns off every CLAUDE.md file.